Two points in a Claude product can be constrained: the content end customers are able to send in, and the content they are able to view. A builder has to put an enforced restriction on at least one of these, and may cover the pair. Relying on the system prompt with neither point constrained falls short. An input limit, an output limit, or the combination is what Claude Platform requires of a non-promptable offering.